A junior associate at a law firm is told by a partner that a client's proposed software name needs a thorough check. The partner asks what kind of search the tool she plans to use in Claude performs, and what it is based on.

She can answer from the Claude marketplace listing for Haloo Trademark Clearance, which connects Claude to Haloo. According to that listing, "Haloo performs a deep, full clearance search, not a knockout." So Haloo places itself on the full-search side of that distinction. On the question of foundations, the listing says the search is built on examiner methodology and trained on real-world trademark outcomes. When she reports back, she should present these points as Haloo's description of its own product: a full search, grounded in examiner methodology and in how real trademark matters turned out.